**When model calls are decrypted and when they can pass through**

A Claude Code session whose tokens also work without the proxy, such as one on a directly registered runner, has each Anthropic API connection checked with Anthropic, after which the connection can pass through still encrypted. Otherwise, model calls, the transcript, and claude.ai connector calls are decrypted and can be forwarded with no separate check. On some routes, including model calls, the token sent by the runner or session is redeemed for its Anthropic token. The self-hosted Agent Proxy performs both kinds of handling.